Before any endpoint detection and response (EDR) install script runs in the Claude Cowork virtual machine on a user's computer, the sensor package has to pass a signature check against the approved key of the vendor named by the admin. The copy and the check happen at each start of the virtual machine, and a valid signature lets Claude run the script inside it, no more than once per start. With the setting left unset, no installation takes place. Claude Desktop performs these steps as part of the EDR sensor integration, in beta on Team and Enterprise plans.